The ClickUp connector for Claude, which links Claude to a ClickUp project management workspace, has separate tools for single tasks and for multiple tasks. An individual task is created with `clickup_create_task`, retrieved with `clickup_get_task` and changed with `clickup_update_task`. The tools `clickup_create_bulk_tasks` and `clickup_update_bulk_tasks` create and update several tasks at once.